To validate a migration, the developer of an insurance-quote chatbot replays 500 saved conversations against Claude Sonnet 5.6 as a batch. Nothing errors, yet live chats then fail with "bound to a different conversation" 400 responses.

The batch concealed the problem. Claude Sonnet 5.6 applies a prefix check to any `thinking` block sent back: the system prompt, tools and earlier messages before it must not have changed. Outside a batch, a Messages API request that fails the check returns a 400 error by default. A batch item that fails it returns no error by default, and the API can drop that item's failing thinking blocks.

An error-free batch therefore doesn't show that the code passes. The developer reruns the multi-turn tests on `claude-sonnet-5-6` outside a batch, where an edit to earlier turns surfaces as an error by default.